Omar administers a media company's Google Cloud projects, and a developer asks him how to see the available skills in their Anthropic-managed Claude deployment there. The developer expected to put the workspace in a header and paste an API key.

For Google Cloud (Anthropic managed), the beta List Skills endpoint (`GET /v1/skills`) is addressed differently. The project and the workspace ID are both part of the URL path on `claude.googleapis.com`, followed by `/invoke/v1/skills`. Authentication is a bearer token produced by gcloud's application-default credentials:

```bash
curl https://claude.googleapis.com/v1/projects/$ANTHROPIC_GOOGLE_CLOUD_PROJECT/locations/global/workspaces/$ANTHROPIC_GOOGLE_CLOUD_WORKSPACE_ID/invoke/v1/skills \
    -H 'anthropic-version: 2026-10-21' \
    -H "Authorization: Bearer $(gcloud auth application-default print-access-token)"
```

Omar gives the developer the values for `ANTHROPIC_GOOGLE_CLOUD_PROJECT` and `ANTHROPIC_GOOGLE_CLOUD_WORKSPACE_ID`. The location segment in this URL is `global`, and the shell fills in the access token each time the command runs.